Separating agent activity from grader activity on a session's event stream comes down to the event type in Claude Managed Agents, a beta feature. Messages and tool use that show progress toward an outcome (a rubric-graded end result) carry `agent.*` types. Grading is reported in three stages, and a session without an outcome never emits them. The beginning of an evaluation over one iteration loop is `span.outcome_evaluation_start`, the heartbeat during the grader's run is `span.outcome_evaluation_ongoing`, and the close of the cycle is `span.outcome_evaluation_end`.